A sales director suspects that a rival paid one of his contractors to hand over a confidential pricing model, and he asks company counsel whether that is the kind of conduct the law punishes. Counsel frames the question with the infringement-triage skill from Anthropic's ip-legal plugin, in the claude-for-legal repository.

As the skill describes it, trade secret misappropriation is acquisition by improper means, or disclosure or use in breach of duty. Citing 18 U.S.C. § 1839(6), it lists improper means as including theft, bribery, misrepresentation, breach or inducement of breach of a duty to maintain secrecy, and espionage, electronic or otherwise. Counsel can compare the suspected payment with two items on that list, bribery and inducement of a breach. Running `/ip-legal:infringement-triage` yields flags on misappropriation showing what cuts each way; the skill never concludes that misappropriation occurred.